# Troubleshooting: Claude Desktop Isn't Following Organization Settings

These entries cover the Claude Desktop controls that Enterprise plan owners set in Organization settings (beta).

**No control takes effect for one user.**
Check the app version and the account. The controls need Claude Desktop 4.29.0 or later, and because they follow the account, they don't apply to a personal account.

**One computer behaves less strictly than the setting.**
Look for a system policy on that computer. A policy that sets the matching key wins there, even if it permits more than the organization's choice.

**"Auto-updates" is off, but one computer ignores the setting.**
Besides `disableAutoUpdates`, look for `autoUpdaterEnforcementHours`, the key that sets the hours before Claude is forcefully restarted to apply a prepared update. It counts as a matching key for "Auto-updates," so a policy that sets it wins on that computer. Even where the setting applies, users can still update from the app menu, and a downloaded update still installs.

**A folder marked "Read only" was changed by Claude's file tools.**
The mark, set in Organization settings > Capabilities, is ignored on folders that contain Claude Desktop's own data, such as a home folder. It also has no effect over SSH to Windows.

**WSL or SSH to localhost stopped working.**
This is expected: both are blocked while workspace folders are limited.

**A folder on the allowed list isn't on disk.**
Listing a folder doesn't create it. Claude Desktop doesn't create missing folders.